**Backend worker calls the Claude API, parses the finished reply, writes it to a database. Should streaming go on my speed-up list?**

Leave it off. Streaming improves the wait that a person feels more than it improves total time, and in your setup nobody watches the response arrive. It isn't a latency lever to pursue for that kind of caller.

Spend the effort on finding where the worker's time actually goes, starting with its timing logs and its code, both unbilled to read. Then match the change to the wait. A long prompt read again on every call points to prompt caching with static content first. Long output points to an output shape or structured outputs, with the warning that a shape can cut content the task needs.